**Q: Spotted a typo in an old message just after firing off a compaction request. It'll never be sent again after the swap, so may I fix it?**

Leave the typo alone. It's true that once you adopt the `compaction` block from the Claude API's on-demand compaction (beta `compact-2026-09-04`), nothing before the block is transmitted. The kept turns, those appended after the summarized range, are nevertheless checked against the summarized messages as they stood when the compaction request was sent.

While the summary is being written you keep taking turns against the full history, so treat everything already sent as frozen. Append new turns only. When the block arrives, drop exactly the messages that the compaction request carried and put the block first.